A weekly hours target recorded in the first-run cold-start interview shows what a student said, not whether it can be sustained. For that reason Anthropic's claude-for-legal Law Student plugin has Claude test the number again against the rest of the student's week, including work, family and commuting, and call the total realistic, tight or unsustainable. When a smaller figure comes out of that conversation, the schedule is built on it and the change is logged under `confidence_flags`. This mandatory step is the life-context sanity check of the `study-plan` skill.